**Adding instructions before a pending tool call is resolved**

An operator reviewing a pending tool call notices that the agent needs one more instruction. In Claude Managed Agents, a session created with `async_tools={"type": "enabled"}` takes that instruction right away as a `user.message`, optionally followed by a `system.message` in one request, although its stop reason is `requires_action`. The pending call still needs its own answer, because only after some stops does a message answer or cancel one. No reply order is guaranteed relative to the open calls, and the response may depend on output from one of the agent's scripts or produce no `agent.message` event at all.